An administrator who wants a regulated team in Claude Enterprise to receive no more than one role's worth of access places that team's members in a group of their own. Pluto, the Claude Academy example company, structures its regulated Payments & Trust function this way. With members in their own group, they end up with nothing wider than the role assigned to it, which is the outcome under the union rule.